**I've practiced law for years and I'm curious about Anthropic's webinar "How legal teams can get started with Claude." My understanding is that it pitches Claude as doing the first pass on our work, using the systems we already have. Have I got that right?**

That's right. One part of Anthropic's on-demand webinar "How legal teams can get started with Claude" deals with where Claude fits in legal work. Anthropic says viewers will see Claude take the first pass on three kinds of task: a contract review, research and drafting. The description also specifies that Claude does this while working from systems that legal teams already use. The presenter of the 45-minute session is Robert Mahari, Head of Claude for Legal at Anthropic.